**Which model reviews actions in Claude Code auto mode**

When auto mode in Claude Code needs an action checked, the first thing that matters is whether the server is reviewing the session. Run `/status` and read `Auto mode server`. A value of `Enabled` means separate classifier requests go out only for calls that fall outside the server's review. The classifier requests that Claude Code does send are addressed, by default, to Claude Sonnet 5.